**Checking one sentence in a team wiki**

*I wrote in our notes: "Claude citations work on any model, always with zero data retention." A reviewer flagged it without explaining. What's off?*

The second half overstates things. Your first claim holds: every Claude model supports citations, the Messages API feature that links Claude's answer to the exact passages in your documents. Zero data retention (ZDR) is a separate question from model support. Citations are eligible for ZDR, but restrictions apply to Covered Models, so "always" is wrong.

A version that your reviewer should accept: "Citations are available on all Claude models through the Messages API. They are eligible for zero data retention, with restrictions that apply to Covered Models." If you want to include the endpoint, the applicable one is `/v1/messages`.